`AccountRef.name`, `EntityRef.name`, `Memo` and `AttachmentCount` are QuickBooks transaction register fields described in the reference for the month-end-prep skill, part of Anthropic's small-business plugin. The reference defines them as follows:

- `AccountRef.name` is the GL (general ledger) account category.
- `EntityRef.name` is the vendor or customer name.
- `Memo` is a free-text description.
- `AttachmentCount` shows that a receipt is attached in QuickBooks when its value is greater than 0.